**Passing options through and shutting down in the right order**

A Python desktop driver usually needs a constructor argument of its own, such as a `display` object wrapping a VNC client, while still accepting the options of Claude's beta computer toolset. Collect those as keyword arguments and forward them to `BetaAbstractComputerToolset20260801` with `super().__init__(**options)`. Order matters at teardown: disconnecting while a call is in progress would pull the desktop out from under it, so the connection closes only after `super().close()`.

```python
def __init__(self, display, **options):
    super().__init__(**options)
    self.display = display

def close(self) -> None:
    super().close()  # first
    self.display.close()
```